Working in a huge game-engine repository, Anders notices that the context percentage at the bottom of Claude Code lags behind the conversation. The figure looks frozen for a while and then jumps.

What he sees is the status line, a customizable bar that runs his shell script and shows what it prints. His script calls `git status`, which takes a long time in that repository. A slow script blocks the status line from updating until the script completes, so the bar keeps showing stale output while it waits.

The remedy is to keep the script fast. It runs frequently during active sessions, so slow operations such as `git status` should be cached rather than repeated on each run. Speed matters for a second reason: when a new update triggers while a slow script is still running, Claude Code cancels the in-flight script.